The managing partner of an architecture studio is ready to automate more work but cannot decide where people should still step in. She wants examples from businesses further along.

Lina Ochman, Anthropic's Head of U.S. SMB, observed in her September 10, 2026 article on the Claude SMB Tour that the owners furthest along deliberately keep a person in the driver's seat. At KBSO Consulting, a women-led, 40-person engineering firm in Indianapolis, new hires review every Claude-generated summary, by design, as on-the-job training. A husband-and-wife branding agency in New Jersey automated its entire proposal-to-contract flow but kept a human "send" on every prospecting email. HireEffect, a 20-person back-office firm in Dallas that handles clients' payroll data, built PII (personally identifiable information) redaction and a registry of every Claude workflow before rolling it out to staff.